**Change review: aligning SCIM and SSO emails for Claude in Ping Identity**

*Proposed change, for a Claude Console organization that uses SCIM provisioning:* "Point the single sign-on (SSO) email at the directory's email attribute, save, and tell everyone to log in again." The comments also hold for Enterprise plans unless noted.

**Comment 1: the change covers only one side.** Claude needs the SCIM email and the SSO email to match. In PingOne, open Connections → Applications → [Claude app] → Attribute Mappings, map `emails[primary].value` (SCIM) to Email Address, map the SAML/OIDC `email` attribute or claim to Email Address, and save.

**Comment 2: PingFederate needs two edits.** The SP connection and the outbound SCIM provisioning channel must each be updated. In the SP Connection's Attribute Contract Fulfillment, source email from the same LDAP or data store attribute that the SCIM channel uses. A custom IdP adapter's contract must include the canonical email attribute, mapped through to the SP connection.

**Comment 3: add a full re-sync.** An incremental sync leaves existing records as they were.

**Comment 4: cleanup is missing.** Ghost accounts (wrong-email seats) may remain, and new logins fail if they fill all contracted seats. Claude's Support team deprovisions them and removes free personal accounts created by mistake. Allow for re-inviting or re-provisioning people afterwards.

**Comment 5: give Claude Code users the right command.** For a Console organization:

```
claude auth login --console --sso
```

Outside Console, the command is `claude auth login --sso`. Each affected person should confirm that the email matches their provisioned seat.